**Q: I committed an `.mcp.json` to the repo we granted to Claude Tag. It picked up our CLAUDE.md, so I assumed it would get the MCP server too. Did I misconfigure something?**

The behavior you're seeing is expected. Claude Tag loads `CLAUDE.md` and `.claude/rules/*.md` when it clones a granted repository, but it does not load the repository's `.mcp.json`. Committing that file therefore gives Claude Tag no MCP server.

There are two routes that do work. You can add the server as a connector. Or you can place the `.mcp.json` inside a plugin, next to the plugin's `.claude-plugin/plugin.json`, attach that plugin, and then add the credential that the server needs.